**Q: How many reference images does Kling 3 Pro take in QuickDesign? Does it do sound?**

One image, and yes. The QuickDesign skill for `@quickdesign/cli` says Kling 3 Pro accepts a single `--image` input only. It has no reference grammar at all, meaning no prompt tags such as `@Image1` that point at particular reference images.

Audio is available through `generate_audio`. The skill adds a warning: for speech, Kling 3 Pro's voice character is generally weaker than Seedance's. That is part of why the skill sends talking-avatar work to Seedance 2.0 R2V (reference-to-video) and suggests Kling 3 Pro for jobs where voice continuity and multi-product reference fidelity are not required.